**`pause_turn` with an unfinished server call and async tools**

The `stop_reason` value `pause_turn` calls for a specific reply when a Claude Messages API response has a `server_tool_use` or `mcp_tool_use` block with no result. Send the response back in `messages` and put no `user` message after it. The API then runs the unfinished server tool or MCP connector call. If you use async tools and have a late result ready (a later `tool_result` for a call first answered with `status: "running"`), send it after the next response that isn't paused.